The testing plan for a grant-application drafting tool has one rule: begin with the smallest Claude model, and move up only when quality falls short. A lower tier passes the eval, the search stops, and the per-draft cost stays uncomfortably high.

This bottom-up sweep of Claude models and effort levels has a blind spot. Escalation is triggered only by a quality failure. When a lower tier meets the quality bar but costs a lot, nothing prompts a step up, so a combination one tier higher at low effort goes untested even if it is both cheaper and better. Measured cost bands of adjacent tiers overlap, so such a combination is possible.

The repair is small. The plan gains one fixed probe, the next tier up at low effort, which runs regardless of whether the lower tier passed.